`pattern` regular expressions and property names in a strict tool's `input_schema` fall under the HIPAA rule that keeps protected health information (PHI) out of tool schemas. A strict tool is a Claude API tool defined with `strict: true`, so that Claude's inputs follow its JSON Schema. The rule treats these two schema parts exactly as it treats `enum` and `const` values. In the Python fragment below, `city` and `check_in` are property names:

```python
"properties": {
    "city": {"type": "string"},
    "check_in": {"type": "string", "format": "date"},
},
```